**Can the rest of my infra team use the cost analysis skill I built in Claude Cowork, or is it only for me?**

You can share it with teammates. A custom Claude Cowork skill like /cost-anomalies, saved from your cloud cost analysis after you gave Claude your rules, already knows your tag scheme, your threshold, and the spikes you have accepted. Once it is shared, any infra engineer can run that same analysis. This is handy mid-month, when something in the spend looks off and someone wants to check it then rather than wait for the monthly report.